Leaving the decision to the executor is not the only option when the Claude API's beta advisor tool is in a request's `tools`. A developer who wants the executor model to consult the advisor model on a given request can require it, provided the executor accepts forced tool use and the request avoids manual extended thinking (`thinking: {type: "enabled"}`) in favor of adaptive thinking. Breaking either condition returns `400 invalid_request_error`. The setting that forces the consultation is `tool_choice` with the value `{"type": "tool", "name": "advisor"}`, named `toolChoice` in Java and PHP and `ToolChoice` in Go and C#.